Two AWS accounts have two different STS issuer addresses, each shaped like `https://<uuid>.tokens.sts.global.api.aws`. When registering one with Anthropic for Claude API federation, a developer picks discovery mode for the key set, because a public JWKS endpoint is exposed at that address. The registration looks like this:

```json
{"name": "aws-sts", "issuer_url": "https://<uuid>.tokens.sts.global.api.aws", "jwks": {"type": "discovery"}}
```

This resource is the federation issuer, and the account-specific address goes in its `issuer_url` field.